Four thousand highly variable genes are what remain of the RNA data before it enters a joint RNA and ATAC model. First, cells are filtered at `min_genes=200`, genes at `min_cells=3`, and the counts are stored in a `"counts"` layer. Gene selection then runs on that layer with `flavor="seurat_v3"`, adding `batch_key="batch"` if several batches exist. These are the RNA preparation settings for MultiVI in the scvi-tools skill of Anthropic's bio-research plugin.

```python
sc.pp.filter_cells(adata_rna, min_genes=200)
sc.pp.filter_genes(adata_rna, min_cells=3)
adata_rna.layers["counts"] = adata_rna.X.copy()
sc.pp.highly_variable_genes(
    adata_rna, n_top_genes=4000, flavor="seurat_v3", layer="counts"
)
adata_rna = adata_rna[:, adata_rna.var['highly_variable']].copy()
```